**Q: I asked Claude to work in a worktree and it has no `EnterWorktree` tool. No `ExitWorktree` either. What would cause that in Claude Code?**

Look at the setting `permissions.blockWritesOutsideWorkingDirectories`. Once that key is on, Claude Code either removes both worktree tools, `EnterWorktree` and `ExitWorktree`, or refuses calls to them.

Worktrees, which are separate working directories with their own files and branch, remain usable while the key is on. For an interactive session, start the session in a worktree from the command line instead of asking Claude to move into one partway through:

```bash
claude --worktree
```

You can add a name after the flag, as in `claude --worktree feature-auth`.